In a monorepo, each service folder sets its own environment variables, and an engineer's shell swaps them automatically through direnv as he moves around. When Claude Code changes into another service folder and runs a command, the new variables are missing. Claude's Bash tool doesn't pick up such per-directory changes on its own.

The fix uses two hooks, which are shell commands that Claude Code runs on lifecycle events. A `SessionStart` hook loads the variables for the directory where he launches Claude Code. A `CwdChanged` hook reloads them whenever Claude moves to a different directory. Both hooks write their output to `CLAUDE_ENV_FILE`, for example with `direnv export bash > "$CLAUDE_ENV_FILE"`. Before each Bash command, Claude Code runs that file as a script preamble, so the command gets the variables of the current directory.